A biotech lab's notebook integration imports everything that scientists produce in claude.ai chats. A scientist asks for the scratch tables that Claude's script wrote midway through an analysis, plus a list of servers it contacted, and the developer can find neither.

Neither is offered. When a chat continues in a session in the cloud, Get chat messages in the Claude Compliance API (Claude Enterprise only) leaves out files that Claude doesn't give the user. Intermediate files stay in the session: they're absent from the message's `files` and `generated_files` arrays, and no endpoint downloads them.

Network connections that the session attempts aren't listed by any endpoint either. The only view of network activity is through the tool calls and results that come back, which appear in a message's `content` as `tool_use` and `tool_result` blocks. The integration should import those blocks and the delivered files.